**When an MCP group escalates a dispute, do all the Core Maintainers rule on it together? I'm a bit worried because one of them works at the same company as the other side.**

The full group does not decide at the outset. Under SEP-2149, the Final Model Context Protocol governance proposal created 2025-01-15, the Core Maintainer group designates one Core Maintainer to resolve the issue and report back to the group. That person should not share organizational affiliation with the parties involved, which addresses your concern. The designated Core Maintainer then takes one of three actions: providing binding guidance, requesting more information, or recommending that the full Core Maintainer group deliberate.